Claude Code voice dictation, the feature for speaking prompts, sends recorded audio as a stream to Anthropic's servers, where it is transcribed. No audio processing happens locally. The speech-to-text service is available only when you authenticate with a Claude.ai account. It is not available when Claude Code is configured to use an Anthropic API key directly, Amazon Bedrock, Google Cloud's Agent Platform, or Microsoft Foundry.